**I've always treated an API key as able to do anything in our Claude Console organization, membership changes included. Still true?**

That assumption is out of date. On January 7, 2027, sensitive actions were blocked for API keys by default in a Claude Console organization. Inviting members was the example given of such an action, so automation that sends invitations with an API key is worth reviewing against that change. The block was described as the default behavior.

A second change arrived the same day: the Admin API became able to manage admins in most Claude Console organizations. The word "most" matters, since the capability was not announced for every organization.